Zapier's shift to an AI-first culture enabled its teams to move faster and work more strategically, according to Anthropic's Claude Enterprise case study. The example given is scheduling: instead of setting a follow-up for next week, teams now suggest meeting later the same day. CEO Wade Foster said of such changes, "Those little gains compound. They build speed, energy, and trust."